**Email to a teammate: why our Claude API coding agent never hits the prompt cache**

Hi Tomasz,

I compared consecutive requests from one session, and our request builder changes several things that it should leave alone.

First, effort. We lower `output_config.effort` for simple turns and raise it for hard ones, and we adjust the thinking configuration along with it. Varying either one between requests can make each request a cache miss. Let's pick both when a session starts and hold them until the cached conversation ends.

Second, `tool_choice`. It flips depending on the workflow step, which is another likely cause of constant misses. We can keep it stable, or we can move the `cache_control` breakpoint so that it sits before the variation point.

Third, the linter tool. We prepend it to the tools array when a user opens a pull request, and that breaks the cache. It should be declared from the very first request with this setting, so that tool search loads it inline:

```
defer_loading: true
```

Please don't apply that flag to the whole array. A request in which every tool is deferred is rejected with `At least one tool must have defer_loading=false`, and the tool search tool must never be deferred.

Last, a related failure. On a model with preserved thinking, we saw `The block is bound to a different conversation`. It appears when a thinking block goes back to the API after we've changed the tools, the system prompt, or a message that comes before the block. For sessions already stuck, we drop the invalid thinking blocks. Going forward, the builder should append updates and stop rewriting what it has sent.

Thanks,
Ines